**Guarding against `None` when reading cost in the Python Agent SDK**

Python code that prints or adds up the estimated cost from a Claude Agent SDK result has to allow for a missing value. Appending `or 0` substitutes zero when the field is `None`, and an explicit `None` check works too. The guard is needed because the SDK types `total_cost_usd` on `ResultMessage`, the message that ends the agent loop, as optional. What the field reports is a local estimate, not the billed amount.

```python
async for message in query(prompt="Summarize this project"):
    if isinstance(message, ResultMessage):
        cost = message.total_cost_usd or 0
```